**How do I find an API key's workspace now?**

*Listing keys through Anthropic's Admin API on `2026-10-21`, and `workspace_id` isn't in the response. What replaced it?*

A `scope` field replaced it in the list, retrieve and update responses for API keys. The values differ from the old field, so treat it as more than a rename:

- For a key belonging to one workspace, `scope.workspace_id` holds that workspace's real ID. This includes keys in the Default Workspace.
- For an all-workspaces key, there is no `workspace_id`, and the field looks like this:

```json
"scope": {"type": "organization"}
```

Filtering works as before: the API key list still takes its `workspace_id` filter. The old response field disappears without an error, so update any code that reads it.